# Code review: a script that adds a second project to Claude Models on Google Cloud (Anthropic managed)

A team already uses Claude Models on Google Cloud (Anthropic managed) in one project and submitted this `gcloud` script to prepare another:

```bash
gcloud services enable claude.googleapis.com --project=my-project-id
```

**Comment 1: a service is missing.** `claude.googleapis.com` serves the API and defines the IAM permissions, and calls fail in its absence, so it belongs here. Every calling project also needs `anthropic-managed-claude.cloudpartnerservices.goog`, which attributes the project's usage to the Marketplace subscription.

**Comment 2: grant the caller a role.** A permission error on the first call points to either the API service not being enabled on the project or the caller lacking `roles/claude.user` or `roles/claude.admin` there. Suggested revision, with the real project ID in place of `my-project-id`:

```bash
gcloud services enable claude.googleapis.com \
  anthropic-managed-claude.cloudpartnerservices.goog \
  --project=my-project-id

gcloud projects add-iam-policy-binding my-project-id \
  --member="serviceAccount:my-app@my-project-id.iam.gserviceaccount.com" \
  --role="roles/claude.user"
```

A test call placed right after these lines may still be refused, because fresh grants and freshly enabled services can need a moment to apply.

**Comment 3: mind who runs it.** If `gcloud` can't find the `cloudpartnerservices.goog` service, run it as the account that made the Marketplace purchase, or reach out to your Anthropic account representative.

**Comment 4: run it once.** Enabling is a one-time action per project. The Claude page and **APIs & Services** offer the same action without a script.

**Comment 5: the script is only part of the job.** Setup has four steps: subscribe in Marketplace, enable services, set up the Anthropic organization, and open the Claude Console. An added project resumes at the second step, so the last two remain after this script runs.